**Subagent panel and fullscreen URL opening (Claude Code 2.1.181)**

The subagent panel in Claude Code, which lists a session's subagents, was improved in version 2.1.181. Idle subagents auto-hide after 30 seconds, and the list caps at 5 rows with scroll hints. Fullscreen mode changed in the same release: opening a URL requires Cmd+click on macOS or Ctrl+click, which matches native terminal behavior.